**Active CA: the condition for MCP tunnel requests to succeed**

An active CA is what a Claude Enterprise MCP tunnel with your own certificates needs before it can carry requests. The CA, or certificate authority, is the issuer of the tunnel's server certificate, and requests fail unless it is active on the tunnel. This fixes the order of work: add the CA, wait 1 minute because a new CA can take time to apply, and only then deploy a certificate from it.